**Q: If I set a Claude Code routine for 2am, my laptop has to be open and awake for it to fire, right?**

No. Routines run on Claude Code's web infrastructure, so nothing depends on your laptop being open. A routine is an automation configured once with a prompt, a repo and connectors, and whether it starts on a schedule, from an API call or in response to an event, the run happens in the cloud. You can close the machine and the 2am job still runs. When Anthropic launched routines in research preview on April 14, 2026, they were available to users on eligible plans who had Claude Code on the web enabled.